When a manager asks how many contacts reps sent to each destination from Common Room, the figure includes failed sends as well as successful ones. The Common Room plugin's manager-report skill describes this count as contacts sent per destination, "success or not". It also sets one rule for the grouping: `sepDestination`, the dimension naming where a contact went, has to be part of it. The metric in question is `recordsAddedToSep`.